Someone who wants live finance data available in Claude for Excel as well as in Claude can find a plugin that lists support for both. It is Aleph, published in the plugins area of the Claude Marketplace on claude.com. Both products are named on Aleph's page as places where the plugin works, alongside its claim of cross-system data from 200+ integrations.